Did the session's pod get the `runc` class, and did it land on a reserved sandbox node? For self-hosted Claude Managed Agents on Kubernetes under the standard `runc` container runtime, a single pod listing answers both questions. `RUNTIME` should read `runc`, and `NODE` should name a sandbox node. Start a sandbox by running a session, and then produce those columns with `kubectl`:

```bash
kubectl -n cma get pods -l anthropic.com/role=sandbox \
  -o custom-columns=NAME:.metadata.name,RUNTIME:.spec.runtimeClassName,NODE:.spec.nodeName
```